Timing decides which token tool to reach for in the Anthropic Python SDK. Once a request has completed, its exact input and output figures are on the response's `usage` property. If nothing has been sent yet and a count is needed first, the method is `client.messages.count_tokens(...)`.

```python
# After the request
message = client.messages.create(...)
print(message.usage)
# Usage(input_tokens=25, output_tokens=13)

# Before a request
count = client.messages.count_tokens(
    model="claude-opus-5-6",
    messages=[{"role": "user", "content": "Hello, world"}],
)
```